To look back at a saved summary of your Claude usage from an earlier month, export your data on the web or in Claude Desktop. The data export is where earlier monthly recaps, the Reflect page summaries on Free, Pro, Max and Ultra plans, can be found. You won't find recaps that you deleted there, or ones the app hides because, for example, an underlying chat, session or task was deleted or a newer recap replaced them. A recap of a deleted chat, session or task is sometimes stored longer and may be exported until its removal.